A grants officer at a nonprofit needs to change the wording on slide seven, fix two cells in a budget sheet, and then make several follow-up revisions. Her requests to Claude have so far been broad and basic, and she wants results that sound like her organization wrote them.

Anthropic addresses this under the heading of how to "prompt with intent" in its on-demand webinar "Best Practices: Claude for Excel and Claude for PowerPoint." Prompting with intent means moving from basic requests to more deliberate techniques. The webinar names three things those techniques make possible: targeting specific slides or cells, chaining edits without losing context, and getting outputs that match an organization's standards and voice. Her single-slide rewrite and cell fixes fall under the first, her series of revisions under the second, and her concern about house style under the third.